**Inherited a self-hosted Claude Managed Agents deployment with some bugs. Two things: who grants access, and should I update before debugging?**

Access is requested through your Anthropic account team. If you're a member of a Claude Console organization that has it already, sign in to the Claude Console at https://platform.claude.com and switch to that organization.

On updating: yes, the first troubleshooting move is to make sure you're running the latest release. The exception is a deployment that's partway through an upgrade or a rollback, so find out whether the previous owner left one unfinished. For an upgrade that failed, read the migration and server logs, fix the cause, and start the new release again.